**Q: I'm new to this plugin. What happens if I ask about someone and Common Room has never heard of them? Is that the end of it?**

No. The Common Room contact-research skill has Claude say "Common Room doesn't have a record for this person." It then turns to Prospector, Common Room's data on people and companies outside your workspace, and looks the person up by name and company. If you gave both, the lookup proceeds directly. With only an email, Claude treats the domain as the company and asks for the name. With only a LinkedIn URL, a Twitter/X or GitHub handle, or a name, it asks for the name and company, because Prospector can't be searched by email or profile URL.